A state's central IT office oversees several agencies, each set up as a separate organization in Claude for Government. The deputy CIO is tired of emailing every agency for its numbers and wants one place to see how much they use Claude and the approximate cost.

Claude for Government has a view at that level. A tenant is the grouping that holds multiple organizations, and it has its own admins and portal. As announced in Anthropic's changelog on Dec 17, 2026, tenant admins at eligible customers can see usage and estimated spend across their organizations on the Analytics page in the tenant admin portal. The deputy CIO needs to be a tenant admin, or work with one, and the state has to be an eligible customer. The feature is in beta.